**My understanding is that PHP LSP helps Claude find its way around a PHP project, not just the one file I'm editing. Is that correct?**

Yes, that matches what the plugin's listing in the Claude marketplace claims. It says that PHP LSP helps Claude better understand the structure of your PHP codebase and "navigate between files, classes, and methods with precision." The plugin works by integrating Intelephense, a PHP language server, into Claude Code. Among the features it offers for `.php` files are go to definition, find all references and symbol search, which are the ones concerned with locating code. Intelephense has to be installed globally for the plugin to function.